A Compliance API record of an artifact export sent to a partner application may not say which partner was chosen. The partner's identity comes from the member's Claude app, which reports the tagged ID of the partner's MCP directory listing at the time it sends the file. If no valid listing ID was reported, the field is missing, and a reported ID has not been independently verified. At `GET /v1/compliance/activities`, this is the optional `partner_mcp_directory_server_id` field of `claude_artifact_sent_to_partner`.